For the next call to read part of a request back from cache, that part has to be closed off by a breakpoint, which ends the span to be reused. The spans lie along a prefix with a set sequence, beginning with the tool definitions in `tools`, continuing with the `system` text, and finishing with the conversation messages. This account of the prefix and of breakpoints comes from commerce-prompt-caching, a skill in the commerce-builder Claude Code plugin of the anthropics/commerce-agents repository.